An `assistant` message whose last block is thinking can't be the end of a Claude API request. Such a message often comes from a response that was cut off, and ending with it gives a 400 `invalid_request_error`:

```text
messages.{i}: The final block in an assistant message cannot be `thinking`.
```

There are two fixes. Add a `user` message after it, or remove the cut-off message and resend the request with a higher `max_tokens`.